A small logistics firm has settled on tools that nobody else in the area seems to use, and Tomasz, who maintains its reporting setup, worries that a ready-made analysis plugin will only work with a fixed list of well-known products.

The Data Analyst plugin in Anthropic's knowledge-work-plugins repository addresses this in its CONNECTORS.md file, which says that plugins are tool-agnostic. They describe workflows in terms of categories, such as data warehouse, notebook and product analytics, rather than specific products. The plugin does ship a configuration file, `.mcp.json`, that pre-configures specific MCP servers, which are the servers that connect the tools. Those entries are not the only choices, since any MCP server in a given category works. Tomasz therefore needs to check that his firm's tool has an MCP server, not that it appears in `.mcp.json`.